# Questions about personalizing Claude Code (March 2026 releases)

**How can I tell several sessions apart at a glance?**
Claude Code 2.1.75 (March 13, 2026) offered two aids on the prompt bar. The `/color` command, added for all users, set a prompt-bar color for the session. The session's name also appeared on the prompt bar when `/rename` was used.

**Can the key that activates voice input be changed?**
Yes. Version 2.1.71 (March 7, 2026) added a keybinding named `voice:pushToTalk`, which made the voice activation key rebindable in `keybindings.json`. The default key was space. Combinations of a modifier and a letter, such as `meta+k`, have zero interference with typing.

**I toggled a setting in `/config`, pressed Escape, and lost the change. Why?**
Version 2.1.72 (March 10, 2026) revised the keys in that menu. Escape became the key that cancels changes, Enter became the key that saves and closes, and Space became the toggle. To keep a change, press Space on the setting and then Enter.

**Can auto-memory be stored in a directory I choose?**
The `autoMemoryDirectory` setting, introduced in version 2.1.74 (March 12, 2026), configures a custom directory for auto-memory storage.

**Does Claude have any signal about the age of a memory?**
Memory files gained last-modified timestamps in version 2.1.75. They were added so that Claude could reason about whether a given memory was fresh or stale.